**When Claude Code terminates a plugin language server that is slow to exit**

A language server declared by a Claude Code plugin gets a limited period to finish a graceful shutdown, and Claude Code terminates its process when that period runs out. From Claude Code v2.1.333 onward, the period is 60 seconds (`60000` milliseconds) unless the plugin specifies otherwise. To lengthen or shorten it, put a positive integer of milliseconds in the server's `lspServers` config, using the optional field `shutdownTimeout`:

```json
"shutdownTimeout": 120000
```